**Architecture of the Chat SDK × Claude Managed Agents Quickstart**

The `managed-agents/chat-sdk` project in the anthropics/claude-quickstarts GitHub repository is a research analyst that lives in a browser chat window with a sessions sidebar. It runs as a long-running Node server built on Hono. The page's `useChat` posts each message to `/api/chat`, the web adapter of Vercel's Chat SDK receives it in `onDirectMessage`, and one Claude Managed Agents session serves each conversation. The Chat SDK is a chat layer with adapters for many platforms, and Managed Agents is the server-side agent behind it.

The design has no database and no mapping table, because the conversation ID is the session ID. The sidebar is `sessions.list`, and transcript replay is `sessions.events.list`. Two app routes expose these: `GET/POST /api/sessions` lists and creates through `/v1/sessions`, and `GET /api/history` replays from `/v1/sessions/{id}/events`.

Replies reach the browser over two streams. The server holds the session's event stream open with `event_deltas` token previews, which are always on, and passes each fragment through `thread.post()` onto the same held HTTP response, so the reply types itself out. A second stream, `/api/activity`, uses SSE and is fed by `TurnHooks.activity`. It carries the tool calls and thinking that the page shows as a live feed.

The analyst itself is an Opus agent with web search and fetch. Bash is turned off, since the agent reads untrusted web pages, and the project's `CLAUDE.md` says to re-enable it only with an approval surface.